A backend developer at a language-learning company is asked whether an AI agent could add people to their OneSignal account, attach the company's own identifiers to them, and look those identifiers up later. Before agreeing, she wants the exact tool names.

The OneSignal MCP server's listing in the Claude marketplace names six tools that concern users, aliases, identities, and subscriptions:

```
create_user
create_subscription
create_alias_by_subscription
create_or_update_alias
get_user_identity
get_user_identity_by_subscription
```

Read by name, `create_user` and `create_subscription` create a user and a subscription. Two tools deal with aliases: `create_alias_by_subscription` and `create_or_update_alias`. The remaining pair, `get_user_identity` and `get_user_identity_by_subscription`, retrieve identities. Each part of the request has a matching name, so she can report that the connector lists tools for creating users, setting aliases, and getting identities.